**I want to join workspace rate limit rows to the org-level rows. What fields do I have to work with?**

Entries from the workspace endpoint of Claude's Rate Limits API contain `workspace_id`, `rate_limit_id`, `"type": "workspace_rate_limit"`, `group`, `models` and `limits`.

Two identifiers link them to entries from `/v1/organizations/rate_limits`. In Anthropic's sample responses, the workspace entry for the "Claude Opus 5.5" group has `rate_limit_id` `rlt_01NwFawrTvAijwqn8AjKVBPS`, which equals the `id` of the organization entry for that group. Both entries also have `group.id` `rlg_01Hq7YkP3mZ9dTwRx4cVbN2s`.

For a durable key, use `group.id`. It is the same in every organization and on every workspace override, and it never changes, whereas an organization entry's own `id` differs from one organization to another.